# Dialogue: "The name is taken, but we have never published it"

*Two engineers at a Claude Enterprise organization discuss a failed Python SDK call to `client.organization.plugins.create(...)`, which sends `POST /v1/organizations/plugins` in the Plugins API.*

**Noor:** The upload came back as `409` with `plugin_name_taken`. Nobody on our team remembers using that name.

**Felix:** The code means the name exists in that marketplace. One of our own attempts may be responsible. The SDK can send a failed upload again by itself, and after a `5xx` the plugin might have been created. So step one is to find out whether an earlier upload was stored.

**Noor:** The error includes `details.plugin_id`. Can I push our files there as a version?

**Felix:** Only if that is the plugin we meant to update, because someone else might have made it. If it is a different plugin, or if `details.plugin_id` is missing, change `name` in the manifest and upload under the new name.

**Noor:** Yesterday's log has a `409` without any `error_code`. Same thing?

**Felix:** No. That one has two causes: another upload with the same name to the same marketplace is still in progress, or a plugin that this API does not list holds the name. Retry with backoff. If it lasts more than a few minutes, rename the plugin in the manifest.

**Noor:** And a `503` with `registration_pending`?

**Felix:** There the plugin was created, but its registration did not complete. Do not resend the create request. Upload the same files as a version of `details.plugin_id`, through `POST /v1/organizations/plugins/{plugin_id}/versions`. For every other `5xx`, check whether the upload was stored.